A data journalist, Oskar, pulls large public datasets into his Claude Code add-on. One server's big file arrives silently shortened, while another server's file produces an error.

His add-on is a mod, a plugin with event hooks, using `$.http.fetch`, where a response body is limited to 4 MiB. Normally `text` holds the first 4 MiB and the rest isn't read. When the `Content-Length` header declares more, the call rejects instead, with a reason that ends `is over the 4194304-byte limit`.

The call ignores that header in two cases:

- On a 204, 205, or 304 response, which requires Claude Code v2.1.299 or later.
- When the last request after any redirects uses `HEAD`, which requires v2.1.296 or later.

Oskar should handle the rejection and treat a `text` that reaches 4 MiB as possibly incomplete.